`injection_location` and `allowed_hosts` are the two settings to inspect when the placeholder of an `environment_variable` vault credential reaches a third party unchanged from a Claude Managed Agents (beta) session. The first may have that part of the request, header or body, disabled. The second, inside the credential's `networking`, may not cover the destination host. In a disabled location the platform neither substitutes nor strips the placeholder, so the literal opaque string is what the service receives.